**Q: Context keeps ballooning in my Claude agent. Summarize it or drop old tool output?**

Check what is filling the window. If it is mostly tool output that can be fetched again, such as file reads, API queries or search results, use tool-result clearing, offered by the Claude API as the `clear_tool_uses_20250919` context edit. Clearing is cheaper than compaction, and for re-fetchable output it is lossless, because the agent can simply call the tool again when it needs the content.

If the bulk is dialogue and the model's own reasoning, there is no tool call that brings it back. Compaction (the `compact_20260112` edit) is the right fit there: it replaces the older conversation with a summary that keeps the substance while giving up verbatim detail.